**Q: We have a pile of tool definitions for our Claude agent already. I assume adopting async tools means rewriting them and marking each tool as either sync or async up front?**

No rewrite is needed, and the choice isn't fixed per tool. With Anthropic's async tools, launched on December 9, 2026, you can keep your existing tool definitions. You decide call by call which results to send later. For a call you choose to defer, your application tells Claude that the result is coming later, Claude can move on to other work, and your application sends the result once it is ready.